**Which Anthropic Python SDK release added `claude-opus-5-6` and `claude-sonnet-5-6`**

Developers looking for the model IDs `claude-sonnet-5-6` and `claude-opus-5-6` in the Anthropic Python SDK find them in a release from 2026-12-21. Passing `webhook_key` to the Google Cloud client became possible that same day, as did working with Academy enrollments. Thinking titles (a beta feature) and a new stop reason, `schema_enforcement_failed`, came in the same batch of changes. All of these belong to version 2.24.0.